A fitness-coaching company runs its main traffic in one workspace on the Claude API and routes all retries through a separate "overflow" workspace, always to the same hard-coded backup model. Retries after refusals are served but never get the caching credit.

Both choices can break fallback credit, the beta that lets a refused request move to another model without paying twice to cache the conversation. The `reason` in `usage.fallback_credit`, available with `fallback-credit-2026-07-01`, tells them apart. `invalid_target_model` says that the chosen model isn't a permitted fallback model for this refusal, and the remedy is to pick a permitted one. `wrong_workspace`, like `wrong_organization` and `wrong_platform`, says that the token was issued somewhere else. The remedy there is to send the retry from where the refusal came. Either correction has to happen within the token's 5 minutes.